**How to fill in severity, routing, fallback and status in ONCALL.md**

In Anthropic's On-Call Kit (anthropics/oncall-kit), `templates/ONCALL.md` is copied to the repository root, and its `{{...}}` placeholders are filled during `oncall-setup` Phase 2, the Interview. A human sets every policy value.

1. **Define severity.** Complete the first two lines; the third is already written.

```markdown
- **Page** (any hour): {{definition}}
- **Business-hours ping**: {{definition}}
- **Morning log line**: everything else
```

2. **Name the deploy check.** State how to tell whether a deploy is in progress: the `deploys` capability binding, a channel or a calendar.

3. **Review the routing tree.** The Mine phase drafts this table of failure classes and owner groups by crossing CODEOWNERS with who actually responded. Resolve its conflicts in the Interview and use only real group handles. The policy has Claude mention an owner only if the tree names one for the diagnosed class (CLAUDE.md rule 12). The row for anything company-blocking says "escalate immediately".

4. **Pick the fallback.** Decide what Claude does when a page-severity finding cannot page because no pager is bound or the call fails. It can @-mention the escalation group in the channel, post to an always-watched channel, or hold for the morning log. Slack @-mentions don't get through Do-Not-Disturb, which makes that option business-hours-grade coverage. The decision is not improvised during an incident.

5. **List health signals.** With no standing status service by default, status questions are answered from open incident records plus these signals, for example merge-queue depth or error rates.

6. **Decide on the `weather` skill.** This opt-in, routine 6 in `templates/routines.md`, is an event-gated standing report. If you take it, set boundaries for sunny, partly_cloudy, overcast and stormy, because the skill only reads them (CLAUDE.md rule 15).